**Telling the Claude API which tunnel to archive**

To pick the MCP tunnel that gets archived, a caller puts the tunnel's ID, a string of the form `tnl_...`, into the URL between `/v1/tunnels/` and `/archive`. That slot is the path parameter `tunnel_id`, the only path parameter that Archive Tunnel takes. The ID should be the right one, because archiving cannot be undone. Archive Tunnel is in the research-preview Tunnels API, which needs `anthropic-beta: mcp-tunnels-2026-06-22` and can change with no deprecation period.